Your Anthropic account team is the contact when a fix for a Claude Enterprise MCP tunnel doesn't work. Send them the tunnel ID and domain, the time of the failure, the output of the tunnel client's `doctor` command, and the log lines. Review those log lines before sending anything, because MCP tunnel logs can hold sensitive data.